Ravi administers cloud accounts for an online retailer whose agents run through AWS. A product-catalog agent has finished a subtask, and he needs a terminal command to file that thread away using the AWS credentials already in his shell.

On Claude Platform on AWS, Archive Session Thread (Managed Agents beta) archives one execution thread of a session. The curl command is:

```bash
curl https://aws-external-anthropic.$AWS_REGION.api.aws/v1/sessions/$SESSION_ID/threads/$THREAD_ID/archive \
    -X POST \
    -H 'anthropic-version: 2026-10-21' \
    -H 'anthropic-beta: managed-agents-2026-04-01' \
    --aws-sigv4 "aws:amz:$AWS_REGION:aws-external-anthropic" \
    --user "$AWS_ACCESS_KEY_ID:$AWS_SECRET_ACCESS_KEY" \
    -H "x-amz-security-token: $AWS_SESSION_TOKEN" \
    -H "anthropic-workspace-id: $ANTHROPIC_AWS_WORKSPACE_ID"
```

The region appears twice, once in the host name and once in the signing string. Ravi sets the session and thread IDs for the path, his access key ID, secret and session token for authentication, and his workspace ID for the final header. No body is sent.